To have Claude look through the transactions, statements, and bank accounts held in a Qonto business account, a user first needs to connect that account to Claude. After the connection is made, Claude can browse all three. The plugin that provides this is Qonto in the Claude marketplace, whose connection is called Qonto MCP.